**Pre-initialization checks in the Zoom plugin's SharedArrayBuffer guide**

The Zoom plugin's SharedArrayBuffer guide shows two checks that an application runs before initializing the Zoom SDK. When `typeof SharedArrayBuffer !== 'function'`, the app warns that HD features will be limited and that COOP/COEP headers (Cross-Origin-Opener-Policy and Cross-Origin-Embedder-Policy) should be enabled on the server. When `!window.crossOriginIsolated` holds, a separate warning says that the page is not cross-origin isolated.

```javascript
// Before initializing Zoom SDK
if (typeof SharedArrayBuffer !== 'function') {
  console.warn('SharedArrayBuffer not available. HD features will be limited.');
  console.warn('Enable COOP/COEP headers on your server.');
}

// Check isolation status
if (!window.crossOriginIsolated) {
  console.warn('Page is not cross-origin isolated.');
}
```